Enterprise Frontier Safeguards (EFS), in beta on Claude Models on Google Cloud (Anthropic managed), is not a HIPAA-eligible service, and a Business Associate Agreement (BAA) with Anthropic does not cover it. Protected health information (PHI) must therefore stay out of any workspace that uses EFS. Workloads that carry PHI go in a separate organization that has HIPAA readiness turned on.